Tests have to be shown capable of failing before they count as proof in Claude Code's Code Modernization plugin. Its `modernize-verify` command introduces the canary, an intentional one-line break that has to turn tests red, and alters a single byte of an output to test the old-versus-new comparison. To expose suites that succeed only on model-chosen cases, the command makes up ten or more fresh inputs and repeats the comparison. These include boundary, empty, huge and unusually ordered inputs, with malformed records added if the user requested exact behavior including quirks.